The process-letter skill, which sits in the Investment Banking plugin of Anthropic's anthropics/financial-services repository, describes the agenda and ground rules that go into a management meeting invitation for a sell-side M&A process. The typical management presentation agenda it gives is overview, financials, operations, growth and Q&A. Its ground rules are no recording, confidentiality and a format for questions.